A `401` logged by `mcp-proxy` ahead of sign-in is not a fault in a Claude Enterprise MCP tunnel. `mcp-proxy` is the tunnel stack's proxy, and the `status` field on its `request completed` lines shows your MCP server's response. The `401` counts as normal only before the member has clicked **Connect** in claude.ai to sign in to the connector. The later tool call must show `200` or `202` for the test to pass.